**SDK client names for the Google managed offering**

The Anthropic SDKs reach Claude Models on Google Cloud (Google managed) through `AnthropicVertex`. Its language-specific forms are:

- C#: `AnthropicVertexClient`
- Go: `vertex.WithGoogleAuth()`
- Java: `VertexBackend`
- PHP: `Anthropic\Vertex\Client`
- Ruby: `Anthropic::VertexClient`

`Vertex` appears in the client name of every SDK. Go is the one that writes it entirely in lowercase.